The `anthropic-beta` header must name the Claude Tag beta on requests to the Claude Tag API:

```text
anthropic-beta: experimental-claude-tag-2026-10-21
```

Without it, every endpoint responds with `404`. An organization for which the API isn't enabled sees the same `404` on all endpoints. Access to this beta is restricted to Claude Enterprise organizations, so confirm your organization type if adding the header doesn't change the result.